**The server replies, yet every check fails**

Access logs at a moving company show its prompt-checking server answering every call, but Claude Enterprise still records failures. With Inference hooks, which hold a prompt until your AI security server returns an allow or deny verdict, a reply isn't enough: it must be usable. The HTTP status picks the error name in **Recent errors**.

| Reply | Error |
| --- | --- |
| Anything but 200, redirects included | `DlpWebhookStatusError` |
| 200 with an invalid verdict or a body above 64 KiB | `DlpWebhookResponseError` |

A status entry can also carry the code returned and the size of the body Anthropic sent, for instance `HTTP 413` · `1.3 MB`. Remove any redirect in front of the endpoint and return a valid verdict with status 200. Outside shadow mode, both errors count toward the circuit breaker, which stops enforcement after sustained failures.